`infrastructure/lib/claude-code-stack.ts` in the Long-Horizon Coding Agent demo (anthropics/riv2025-long-horizon-coding-agent-demo) places its entire policy attachment block behind one condition:

```ts
if (agentCoreRoleName)
```

`agentCoreRoleName` holds the name of the AgentCore execution IAM role that receives the policies. Because of this gate, the project's `LEARNINGS.md` says it is safe to deploy the CDK stack with an empty role name in the first of its two deployment passes, using `make deploy-infra AGENTCORE_ROLE_NAME=""`.